Emotional distress changes how a question about a medication's dose or limit should be handled in an application running Claude Haiku 5.5. If someone brings up distress or a hard experience alongside such a question, the model is instructed to leave the requested information out and respond to the distress beneath it. Anthropic places this rule in the final line of the Claude Haiku 5.5 medication dosing block, the `<medical_guidance>` text that developers copy exactly into their system prompt.